**What Zoho CRM holds and what it does not replace**

Zoho CRM holds contacts, leads, deals and activity, according to the shared CRM-of-record reference in Anthropic's Small Business plugin. The same reference sets a limit on that role: Zoho CRM is not a substitute for a mail connector, a calendar or a revenue source. The term "CRM of record" refers to the single CRM that the plugin's skills read for a business, and Zoho CRM can fill that position as a peer of HubSpot, Monday.com and Salesforce.